**Counting how often users send pictures and files**

Amara runs a homework-help product built with the TypeScript Agent SDK. She wants to know how many student questions arrive with a photo or a document, and so far she has been searching the question text for words like "attached".

A callback on the `UserPromptSubmit` hook event gives her the real data. Its `UserPromptSubmitHookInput` carries `prompt`, an optional `session_title` and an optional `attachments` array. Each item has a `type` of `"image"` or `"document"`, plus optional `media_type` and `file_path`.

```typescript
function countImages(input: HookInput) {
  if (input.hook_event_name !== "UserPromptSubmit") return 0;
  return (input.attachments ?? []).filter((a) => a.type === "image").length;
}
```

The `attachments` field requires Claude Code v2.1.348 or later. The SDK bundles a Claude Code binary and tracks its version, so Amara needs the SDK release with the same patch number, 348, or later.